# Diagnosing surprises after updating to Claude Code 2.1.359

Each symptom here traces back to a change in Claude Code 2.1.359 (January 5, 2027).

**Symptom:** A local MCP server does not start, or one of its search-path entries is skipped.
**Cause:** In some cases the release responded this way when the server's settings held a variable that had not been expanded, such as `%NAME%`.
**Fix:** Write the full path, as the message advises.

**Symptom:** A plugin remains at one commit.
**Cause:** The plugin is listed with its marketplace's own git address, and the marketplace's `ref` is a commit id. Such plugins began staying at that commit.
**Fix:** Name a `ref` or `sha` for the plugin.

**Symptom:** An Enterprise admin console gateway refuses tool search requests.
**Cause:** Sessions at these gateways began sending tool search requests in this version.
**Fix:** If the error is something other than 400 or 422, turn off "Enable tool search" in the console.

**Symptom:** Claude Code asks whether to switch models.
**Cause:** A message was flagged. On third-party providers and with telemetry off, the release added this question, which is asked once.
**Fix:** Set `switchModelsOnFlag` to skip it.

**Symptom:** Claude in Chrome obeys an organization policy on a machine where `ANTHROPIC_BASE_URL` is set.
**Cause:** This is the behavior that 2.1.359 introduced. With that variable set, Claude in Chrome follows the organization's Claude in Chrome policy.